A user sends a follow-up message to an agent at a moment when one of the agent's tool calls is still running. On Claude Managed Agents, the agent can reply to that message and can keep making progress on its task without waiting for the call to end. The feature that provides this behavior is async tools in Claude Managed Agents.